An estimator receives a drawing for a part the shop has no current routing for and needs machine hours to price it. Claude for Manufacturing falls back on `### Machining data` in the plant profile, which is scoped to a site. The `quote-build` skill's hours ladder and the `rfq-to-quote` skill's design step both read it when a part has no current routing. It holds a machine-class table with work centers, cell, setup hours, tool change minutes and basis:

```markdown
| LATHE-2AX | DOOSAN-PUMA-07, DOOSAN-PUMA-03 | CELL-C | 1.00 | 0.2 | measured |
```

It also holds cutting data by material and tool class, giving SFM, chip load in ipt and basis, along with a variance flag threshold and a stale interval, shown in the template as 365 days.